**My agent overwrote a file and ran a shell command without asking anyone. Bug?**

That is the default. The agent toolset in Claude Managed Agents (beta) uses `always_allow`, so `bash`, `write`, and `edit` run every call without approval until you change their policy. Set them to `auto`, where the server evaluates each call. Use `always_ask` for one whose changes outside the sandbox you cannot undo, and for `bash` if you relay end-user text. Keep `read`, `glob`, and `grep` on `always_allow`, because they read sandbox files and change nothing. In Python:

```python
tools = [{
    "type": "agent_toolset_20260401",
    "default_config": {"enabled": False, "permission_policy": {"type": "always_ask"}},
    "configs": [
        {"name": "grep", "enabled": True, "permission_policy": {"type": "always_allow"}},
        {"name": "edit", "enabled": True, "permission_policy": {"type": "auto"}},
        {"name": "bash", "enabled": True, "permission_policy": {"type": "auto"}},
    ],
}]
```